**Is `compaction` a boolean?**

*Tried guessing `compaction=True` in the Python SDK. What does the parameter really take?*

It takes an object. To request an on-demand summary from the Claude API, the value is `{"type": "summarize"}`. In a raw JSON request body the field looks like this:

```json
"compaction": {"type": "summarize"}
```

In the Python SDK, pass `compaction={"type": "summarize"}` to `client.beta.messages.create`. Put the conversation in `messages` just as it currently stands. The API then summarizes every message in that request, one time, and hands back a `compaction` block with the summary. Because on-demand compaction is in beta, the request also needs the `compact-2026-09-04` header. If the last `assistant` turn ends in a tool call, add that turn's tool results before compacting, or the API rejects the request.